**Q: Why does escalation-flagger lean toward escalating when it isn't sure?**

The skill, which ships in the commercial-legal plugin of Anthropic's claude-for-legal repository, states its rule as "When in doubt, escalate," and it justifies the rule by comparing two mistakes. By the skill's estimate, an unnecessary escalation takes about 30 seconds of the approver's time: they read it, say "fine, proceed," and the record shows that they saw it. A missed escalation means the company signs a term nobody approved, which the skill calls "a one-way door." Its conclusion is that "the costs are not symmetric," so an uncertain case goes up to the approver.